SEP-1850, the PR-Based SEP Workflow process proposal for the Model Context Protocol (MCP), created on 2025-11-20, was accepted unanimously. The MCP Core Maintainers voted in a Discord poll, with 8 yes, 0 no and 0 absent. On security, the proposal states that it brings no new considerations beyond the standard code review process for pull requests. It has reached Final status and is preserved as a historical record of the accepted design.